**Organization plugin settings across permission policies (Enterprise Admin Console)**

**Organization plugin settings** are tool permissions. For a Claude Desktop 3P user with several per-group permission policies, they come from the highest-ranked policy that sets them, or else from the organization-wide settings. The exception is a user who gets marketplaces from several policies: then the permissions in all of the user's policies apply. If several policies set permissions for the same server, only the highest-ranked of them applies to that server, so a lower-ranked policy's block on one of that server's tools has no effect.